**Spacing Zoom Video SDK commands 17 milliseconds apart**

A gap of 17 milliseconds between sends works out to about 60 per second, matching the Zoom Video SDK command channel's 60 messages/second limit. The Windows example in the partner-built Zoom plugin stores that gap as `MIN_INTERVAL_MS = 17` and measures elapsed time with `std::chrono::steady_clock`. If too little time has passed, the thread waits out the difference before recording the new send time and broadcasting:

```cpp
if (elapsed < MIN_INTERVAL_MS) {
    std::this_thread::sleep_for(
        std::chrono::milliseconds(MIN_INTERVAL_MS - elapsed));
}

m_lastSend = std::chrono::steady_clock::now();
return handler->SendToAll(cmd);
```

These lines belong to `SendWithRateLimit`, a method of the class `RateLimitedSender`.